A slide deck made by the agent in Anthropic's Eval-Driven Agent Development workshop can be turned into two different forms: pictures of its slides and measurements of its structure. The structural metrics are pulled from the pptx deck file by `src/parse-pptx.ts`. The pictures are per-slide JPGs, converted with Docker on the local machine by `src/render.ts`. To get the JPGs for the `technology` task's deck, a participant runs `npm run render -- technology`.